Halfway through building a deck on machine learning, a university lecturer gets stuck. He has two vivid colors, a strong blue and a very bright cyan, and cannot remember which one should be the main accent and which one is meant for making something stand out.

His deck follows Tech Innovation, a theme in the theme-factory skill of Anthropic's anthropics/skills GitHub repository, and the theme assigns each color a role. Electric Blue, `#0066ff`, is the "Vibrant primary accent." Neon Cyan, `#00ffff`, is the "Bright highlight color."

So he applies `#0066ff` wherever a slide needs its main accent and uses `#00ffff` when he wants to highlight something. The two are half of a four-color palette that also holds Dark Gray (`#1e1e1e`) and White (`#ffffff`).